Web domain restrictions in Claude Managed Agents need two things: the `managed-agents-2026-04-01` beta header, and an `allowed_domains` or `blocked_domains` list on the `web_search` and `web_fetch` entries of the agent toolset. The lists have limits. Each holds at most 64 domains, every domain must be ASCII, and a domain listed for `web_fetch` cannot include a path. The feature is in Beta for all models on the Claude API, Claude Platform on AWS, and Claude Models on Google Cloud (Anthropic managed).